**`block_ms` null values by language**

`block_ms` accepts a null value, which makes the self-hosted work poller in Claude Managed Agents (beta) check the queue without blocking.

| SDK | Option | Non-blocking value |
| --- | --- | --- |
| Python | `block_ms` | `None` |
| TypeScript | `blockMs` | `null` |
| Go | `BlockMs` | `param.Null[int64]()` |

If you pass a number, it must be from 1 to 999 milliseconds. Leaving the option out gives the default 999ms long-poll, which does block.